Action destinations, action logs and workflows each have a tool with "list" in its name in one Claude marketplace plugin: `commonroom_list_action_destinations`, `commonroom_list_action_logs` and `commonroom_list_workflows`. Four more names in the same tool list refer to message drafts, sequences, contacts and analytics, namely `commonroom_get_message_drafts`, `commonroom_enroll_in_sequence`, `commonroom_push_contacts` and `commonroom_query_analytics`. All seven belong to the Common Room connector for Claude.